Before her sales team adopts a new connection to its relationship software, operations manager Priya writes an internal reference sheet. She needs a complete inventory of what the connection exposes, with exact names.

The Cloze MCP listing in the Claude Marketplace, for Cloze Relationship Management, supplies it. The Cloze MCP Server provides 20 tools:

```
about_me
add_note
add_todo
full_content
person_add
person_change
person_count
person_find
person_find_steps
person_tags
person_views
project_add
project_change
project_count
project_find
project_find_steps
project_tags
project_views
save_draft
timeline
```

Priya can verify the total by grouping the names. Seven begin with `person_`, seven begin with `project_`, and six have neither prefix, which adds up to 20. The listing says that the server lets users securely access their Cloze data and take action, and these are the tools it names for the server.